**Can I trust the effort level we tuned last time?**

*We spent weeks finding the right effort setting and polishing system prompts for Claude Opus 5. I'd love to carry it all to Claude Fable 5.2 untouched. Okay?*

Retest before relying on it. Effort controls how deeply Claude Fable 5.2 thinks, and the model supports all five levels with a default of `high`. Re-run your effort sweep, meaning a comparison across effort levels, on your own evals with `claude-fable-5-2`. Establish new baselines for cost and latency as well. Prices differ: Claude Fable 5.2 costs $8 USD per million input tokens and $40 USD per million output tokens, versus $5 USD and $25 USD for Claude Opus 5. Also review the system prompts, skills and other instructions you carry over, since they were designed for earlier models.